**Do I always need `ANTHROPIC_API_KEY` for Claude Code in GitLab CI/CD? I assumed so, but we're going through AWS.**

No. `ANTHROPIC_API_KEY` is required only when the job uses the Claude API. Amazon Bedrock and Google Cloud's Agent Platform do not use it. Those two providers take provider-specific environment variables instead: `AWS_REGION` in your AWS case, or project and region variables for Google Cloud's Agent Platform. An Agent Platform job, for comparison, can set these:

```yaml
variables:
  CLOUD_ML_REGION: "us-east5"
  CLAUDE_CODE_USE_VERTEX: "1"
  ANTHROPIC_VERTEX_PROJECT_ID: "$GCP_PROJECT_ID"
```

Use provider-specific OIDC where possible so that no long-lived keys are stored. Keep in mind that Claude Code for GitLab CI/CD is in beta, so features may evolve.